**Matching file tasks to Ruby method names**

Each stage in handling a file on Claude Platform has a matching call in the Anthropic Ruby SDK, version 1.64.0 or newer. Putting a file in storage maps to `upload`. Looking up information about it maps to `retrieve_metadata`. Surveying the stored files maps to `list`, and retrieving a file that Claude generated maps to `download`. Getting rid of one maps to `delete`. These Files API methods, out of beta and header-free, are all called on `client.files`.